A reviewer checking an agent's first commit on a demo project tracker needs to know which files should exist and whether any types were typed out by hand. For Canopy, the answer is in `prompts/canopy/BUILD_PLAN.md` in Anthropic's archived repository anthropics/riv2025-long-horizon-coding-agent-demo.

The plan tells the coding agent to write the exact Zod schemas it supplies as the first coding step, Phase 1. Under `shared/src/`, the `schemas/` folder holds `common.ts`, `project.ts`, `issue.ts`, `sprint.ts`, `board.ts`, `comment.ts`, `search.ts` and an `index.ts` that re-exports them. Beside that folder sits `types.ts`, whose types come from `z.infer<>` and are never manually written. The file `endpoints.ts` is a route map listing method, path and request/response schemas, and a top-level `index.ts` re-exports everything. A handwritten type in `types.ts` would break the plan's rule.